**200 lines: a rule of thumb in Claude Code**

Under 200 lines is the suggested length for the file of project conventions that Claude Code loads in every session, CLAUDE.md. The figure is a rule of thumb. A project whose file keeps expanding can trim it by relocating reference material to skills, Claude Code's on-demand units of knowledge and workflows, or by dividing the instructions among files in the `.claude/rules/` directory.